With `order_by=updated_at`, the Claude Compliance API's `GET /v1/compliance/apps/sessions/remote` serves as a poll for remote sessions (those that run in the cloud) with new activity. Three rules apply, and breaking any of them returns a 400 `invalid_request_error`:

- `updated_at.gte` or `updated_at.gt` must be present.
- The first-page bound must be no more than 30 days ago.
- `organization_ids[]` is the only other filter allowed.